Claude Sonnet 4.6 goes by `claude-sonnet-4-6` on the Claude API, and that string resolves to a single fixed model snapshot on every request. It is a dateless ID, meaning a model ID with no snapshot date at the end. From the Claude 4.6 generation onward, the dateless ID is the canonical model ID for its release. Developers often misread such an ID as an evergreen pointer that follows the newest or best-performing version, but no such routing takes place.